At a farm-equipment dealer, the developer of a parts-lookup assistant reads the word "create" in a method name and assumes Claude Platform will generate an encryption key for the dealership to own. He has not opened any cloud key service yet.

The order runs the other way. With a customer-managed encryption key (CMEK), the key must already exist in AWS KMS, Google Cloud KMS, or Azure Key Vault before the Admin API registers it as an external key. He must also keep the values that the provider's CMEK setup steps say to copy. The create call's `provider_config` takes these values:

- AWS KMS: the key ARN, as `kms_arn`.
- Google Cloud KMS: the full key resource name, as `key_name`.
- Azure Key Vault: `vault_uri`, `key_name`, and `tenant_id`.

Claude Enterprise, Claude Platform on AWS, and Claude Models on Google Cloud (Anthropic managed) follow their own CMEK steps.